**Q: My bash tool log lines have a timestamp, the command Claude asked for, and the output. Is anything missing?**

They lack a link back to the request that caused the command. For the Claude API's bash tool (`bash_20250124`), audit records should include whatever ties them to the originating request in your application. Two examples are the end user and the `tool_use_id`. The latter is the identifier, such as `toolu_01A09q90qw90lq917835lq9`, that arrives as the `id` of Claude's `tool_use` block and that you send back in the matching `tool_result`. Add these fields in the single wrapper that all commands pass through, the one that records the command before it runs and the output after it completes.